**Q: What can Claude's Compliance API actually read? Only event logs, or conversation content too?**

That depends on the organization type. The Compliance API reads a Claude organization's activity records from code. In Claude Enterprise, the kind of organization for Claude apps such as claude.ai, it also reads chats and files.

In a Claude Console organization, which is for building with the Claude API, it provides activity records. A Console Admin API key can read those records through the Compliance API if the key was created after the Compliance API was turned on.

Where a company has a parent organization holding linked Claude Console and Claude Enterprise organizations, the Compliance API is turned on once for the parent and applies to every linked organization.